Ines is the only development officer at a community food charity. Before drafting anything with Claude, she logs in to Blackbaud and Candid, copies what she needs into a document, and pastes it into the chat. A board member asked whether Claude works with the software charities actually use, and she had no answer.

It does, through Claude for Nonprofits, one of Anthropic's industry solutions. It offers getting-started material and connectors for three services: Benevity, Blackbaud and Candid. A connector is an integration that links Claude to an external tool or data source. Two of the three are systems Ines already copies from, so she can begin with the getting-started material and then look at the Blackbaud and Candid connectors. Benevity is covered too if the charity uses it.